Switching between a code editor, a pricing page, documentation tabs and a terminal has worn down Mei, a backend engineer who ships internal tools. She wants one ordered path from finished code to a running application on AWS.

The Deploy on AWS plugin in the Claude plugin marketplace provides a guided workflow with five stages, all completed without leaving the editor:

1. Analyze the codebase.
2. Give service recommendations.
3. Give monthly cost estimates.
4. Generate Infrastructure as Code, in CDK or CloudFormation.
5. Execute the deployment.

Infrastructure as Code is the practice of defining cloud resources in files. In this sequence, the monthly cost estimate comes third, so Mei sees it before the infrastructure code is generated and before the deployment runs. She needs the AWS CLI with configured credentials to use the plugin.